`server/discover` is where a Model Context Protocol (MCP) server announces that it offers the Events extension, according to SEP-3415 (created 2026-10-05, status Final). The capabilities in its result carry the extension identifier and settings:

```jsonc
{
  "result": {
    // Other response fields...
    "capabilities": {
      "extensions": {
        "io.modelcontextprotocol/events": {
          "listChanged": true,
        },
      },
    },
  },
}
```

Events lets clients subscribe to upstream occurrences such as new emails or incidents. It applies to protocol revision `2026-07-28` and later, since earlier revisions lack `server/discover`.